**I assumed that once Claude is hooked up to Ironclad, everyone on the team gets the same search results from the whole repository. Is that how it works?**

No. With the Ironclad Contracts plugin, results are automatically scoped to each user's permissions. The search that Ironclad's MCP server gives Claude is an extension of Ironclad's contract search, and what comes back depends on who is asking. Two colleagues with different permissions could both ask Claude to "show me vendor agreements with termination for convenience clauses", and each answer would be limited by that person's own access. Ironclad says the result is that teams spend less time searching and more time acting on what they find.